# Code review: an Argo CD Application for a Claude Enterprise MCP tunnel

The pull request deploys an MCP tunnel stack named `mcp-tunnel` on Argo CD 3.1. It edits the Application of a tunnel stack that is already running, reuses that stack's values, and adds the `tunnel-setup` Secret to the Application's manifests. The proposed source block is this:

```yaml
source:
  repoURL: oci://us-docker.pkg.dev/anthropic-public-registry/charts/tunnel
  path: .
  targetRevision: <chart-version>
  helm:
    valuesObject:
      setup:
        skip: true
```

**Create a separate Application.** Reusing the Application of a running tunnel stack replaces that stack. The new Application should carry this install's name, and its destination should be the namespace with the same name.

**Change `targetRevision`.** The `repoURL` and `path: .` are correct for Argo CD 3.1 or later. The revision needs to be `<chart-digest>`, the digest that we verified. With a version there, Argo CD deploys whichever chart the registry serves.

**Set `setup.skip` to `false` for this sync.** The values are in the right place, under `helm.valuesObject` inside `source`. The copied `setup.skip: true` must become `false` for the install sync.

**Remove the Secret from the manifests.** `tunnel-setup` holds the setup token, which an Owner provides so that the stack's setup component can add its certificate authority (CA) through the tunnel certificate API (beta). That component runs before Argo CD applies the Application's manifests, so the Secret has to be created outside them. Had this install used the **Your own CA** option, `tunnel-ca` would also stay out, so that a prune couldn't remove it.